The iOS Lifecycle Workflow page of the partner-built Zoom plugin for Claude tells Zoom Video SDK apps where their picture of a session should come from. Step five of its operational sequence says to "Handle participant and media callbacks as the source of truth." The matching flowchart stage is "Render remote state from events," meaning that what the iOS app shows about remote state is drawn from those participant and media events.